**Q: After a declined request, our app inserts a message explaining what happened and lets the chat go on. Sometimes Claude Opus 5.6 then argues that the request shouldn't have been declined. How do we tone that down?**

Change how your message describes the refusal. A refusal is a normal response with `stop_reason: "refusal"`, returned when a safety classifier declines a request. If an application tells Claude Opus 5.6 about such a refusal and then continues, the model might remark that the refusal looks mistaken.

Anthropic suggests specific wording for describing a refusal to Claude Opus 5.6. Use that wording in place of your own explanation. It reduces these remarks, though you shouldn't count on it removing every one.